# How to write a whole plugin eval case in `case.yaml`

A Claude Code plugin eval case, run by `claude plugin eval` (v2.1.269 or later), can live in one YAML file with no `prompt.md` beside it.

1. **Start with the required keys.** `case.yaml` needs `schema_version: "1.1"` and `name`.
2. **Put case-level fields at the top level.** These are `description`, `tags`, `plugins`, `runs`, and `expected_outcome`. `plugins` holds plugin directories relative to the case directory. Leave it out to test the nearest enclosing plugin, or write `["../.."]` if auto-detection fails.
3. **Nest run settings under `execution:`.** `model`, `max_turns`, `timeout_seconds`, `allowed_tools`, `disallowed_tools`, `append_system_prompt`, and `env` belong there, and so does the prompt itself, as `execution.prompt`.
4. **List the graders.** A grader is a pass/fail check. Each entry under `graders` has a `name` plus the keys a `graders/*.md` file would carry in frontmatter: the required `type`, an optional `weight` (default `1`, any positive number), an optional `arm`, and the type's own options. An `llm` grader's rubric goes in `criteria`.

```yaml
schema_version: "1.1"
name: explain-config
plugins: ["../.."]
execution:
  max_turns: 20
  prompt: Explain how to set the log level.
graders:
  - name: mentions-level
    type: regex
    pattern: log level
    target: last_message
  - name: clear-steps
    type: llm
    weight: 2
    focus: last_message
    criteria: The reply gives steps a new user can follow.
```

The `regex` grader names its input with `target` and the `llm` grader with `focus`. Both keys accept `last_message` (Claude's final response text, and the default), `trace`, `files`, `{ source: file, path: <path> }`, or `mock_calls`, which holds each call to a mocked MCP tool with its input and the mock's answer.

`arm` is unset here. `with-only` would drop a grader from scoring in a two-arm run (plugin versus no plugin), and `both` would force scoring in both arms for a grader Claude Code would otherwise exclude.